**Q: Licenses are sorted and my announcement is written. Is there anything technical I should check before I tell everyone Claude Code is live?**

Test Claude Desktop sign-in on at least one machine in your company's environment. Claude Code is built into Claude Desktop, so that sign-in is the first step your announcement asks people to take. If you're also offering the terminal route, test the install command as well:

```
curl -fsSL https://claude.ai/install.sh | bash
```

The purpose is to catch proxy or firewall issues before, say, 200 people hit them. That's why the test machine should be in your own environment. This check is one of the "before you send" items in Anthropic's Claude Code communications kit.